A workflow, in an application built with Claude, is a predefined series of calls to Claude. It is designed to solve a known problem or a known set of problems. The pattern can be compared to a recipe: the developer knows exactly which ingredients are needed and exactly which steps to follow.